Tobias runs a two-person translation agency and has abandoned several to-do apps because filling in forms for each job felt like extra work. Old entries piled up until he stopped trusting the list. He would prefer to mention a task in passing and have it tracked.

The Productivity plugin for Claude manages a task list written in markdown, a plain-text format. Claude reads the list, writes to it, and executes against it. Users add tasks naturally in conversation, so Tobias can say that a contract translation needs to go to a client, with no form involved. From there Claude tracks the status of tasks, triages stale items, and syncs with external tools. The triage addresses his pile of old entries, and he can request a quick pass over them with the `/update` command.